Summary-only compaction is one of four substitutes for editing conversation history on the Claude API. Its companions are server-side context editing, turn-scoped `clear_at` reminders that are never deleted, and mid-conversation messages, either `role: "system"` or tool-change. They let a client keep its transcript append-only, which is the lasting cure for the 400 `Invalid signature in thinking block ... bound to a different conversation`. That error follows edited history replayed with thinking blocks on every account for Claude Fable 5.2, Mythos 5.2, Opus 5.6 and Sonnet 5.6, and under preserved thinking for Fable 5.1, Mythos 5.1, Opus 5.5, Sonnet 5.5 and Haiku 5.5.